**Q: Help me sanity-check an estimate. A nightly job on Claude Sonnet 4.6 reads about 10 million tokens and writes about 2 million. What does one run cost?**

At base rates, Claude Sonnet 4.6 charges $3 per million input tokens and $15 per million output tokens (often written $3 / $15 per MTok). For your job:

- Input: 10 × $3 = $30
- Output: 2 × $15 = $30
- Total: $60 per run

Sending the same requests through the Batch API applies a 50% discount to both input and output. For Claude Sonnet 4.6 that works out to $1.50 per million input tokens and $7.50 per million output tokens, which brings the run to $30. These figures leave out prompt caching, which has its own rates.